A property-management app keeps its maintenance database behind a tool server on a private network, with no public address. The developer wants Claude to query that server, and she hopes to reuse client code written for OpenAI's request format by changing only the URL.

Neither plan works on Claude Platform on AWS, the Anthropic-operated platform billed through AWS. The tool server is an MCP server, and MCP tunnels are not available there: only MCP servers exposed over the public internet are supported. OpenAI-compatible API endpoints are not available either. She should call the Claude API endpoints directly, for example with the `AnthropicAWS` client in the Python SDK.

Three more capabilities are not currently offered on Claude Platform on AWS: fast mode, linked billing (beta) and workload authorization grants (beta). Her migration plan should not depend on any of them.